After a reorganization, the team behind an architecture firm's drawing-annotation tool wants its Claude workspace to use a newer encryption key. The engineer considers two shortcuts in Terraform: changing the workspace's `external_key_id`, or editing the existing key resource so that it describes the new key.

Neither shortcut is open to her. Attaching an encryption key to a workspace is permanent, so the key can be neither detached nor replaced. The Anthropic Terraform provider also locks the key resource: as soon as any workspace uses an `anthropic_external_key`, its `provider_config` can't be changed.

To use a different key, she creates a new workspace with that key. Anthropic must be granted access to the new key before it is attached. Because this attachment is just as permanent as the first, she confirms that she has the right key before attaching it.